**How to verify a Flutter Zoom Video SDK upgrade, following the Zoom plugin's checklist**

This procedure follows the Version Drift troubleshooting page in the partner-built Zoom plugin for Claude, found in anthropics/knowledge-work-plugins. It applies when you upgrade the Flutter wrapper for the Zoom Video SDK.

Begin with the package itself. Read the wrapper's version metadata and its changelog, then compare both with what the package actually contains. This comparison is step one of the checklist and comes before any testing.

Next, turn to the API your code calls. Re-validate the enum names you reference and the signatures of the helper methods you invoke. An enum name here means a named constant value in the API, and a signature means a method's name together with its parameters.

Then exercise the session lifecycle in order. The checklist gives the sequence as init -> join -> media -> leave -> cleanup, so the run starts at initialization and ends at cleanup.

After the lifecycle run, re-check the event constants your app listens for and the error handling mappings it relies on, meaning the way errors are matched to handling in your code.

Finish with smoke tests, which are quick checks that a feature basically works. The checklist lists chat, share, recording and transcription, with the condition "if used." An app that has chat and share but neither recording nor transcription needs only the chat and share tests re-run in this final step.